# Repairing a project copied by Claude Desktop before version 5.11492.0

Claude Desktop on third-party (3P) can automatically copy data stored under an earlier third-party configuration. When that copy ran on a version before 5.11492.0, copied projects may need repair.

**Check the folder.** On the copied project's page, click the **Folder** row and expand the project's folder in the **Folder** dialog. **Empty folder** means the copy didn't keep the original folder, whose files remain where they were. Close the dialog and fix it once per affected project:

1. Next to **Folder**, click **Add**, then **Choose a different folder**. If the menu shows **Choose a folder** instead, select that first.
2. Select the project's original folder.
3. Click the **Folder** row again. Both folders are listed and can share a name, so expand each one and click the **x** on the one showing **Empty folder**.

New tasks now work in the original folder. Sessions copied with the project still use the empty one, so start a new task to work with your files.

**Fix the rest.**

- Enter a missing description again on the project's page.
- Accept the project's instructions. Immediate use applies only in 20.12914.0 or later, and a project that an earlier version copied waits for acceptance.
- Add the project's links again, since they aren't copied.
- Reconnect any task folder that isn't connected, and reattach files to sessions.
- Archive duplicate projects and delete duplicate scheduled tasks you don't need.
- Set each scheduled task's permission mode. Every task waits for your approvals until you do.